**Is ignoring host requests harmful on claude.ai or Claude iOS?**

An MCP App widget built on a custom `postMessage` bridge, rather than the production-recommended `App` class from `@modelcontextprotocol/ext-apps`, gives up nothing on claude.ai on the web or Claude iOS by ignoring the liveness check and the pre-unmount cleanup request. On the web, Claude sends widgets neither one. On iOS, the cleanup request arrives only as the user leaves the conversation. This holds for those two hosts specifically, and the requests in question are `ping` and `ui/resource-teardown`.